**Q: Claude API, detach one workspace from a federation rule. Which call?**

Use Remove Federation Rule Workspace, a beta organization endpoint of the Claude API. It takes the `DELETE` method, and its path holds two identifiers, the federation rule's and then the workspace's:

```
DELETE /v1/organizations/federation_rules/{federation_rule_id}/workspaces/{workspace_id}
```

Fill in `{federation_rule_id}` with the rule and `{workspace_id}` with the workspace being removed from it. Authentication has to be an OAuth access token scoped to `org:admin`. Admin API keys are not accepted by this endpoint, so get the token through `ant auth login --scope org:admin` or through a workload identity federation rule.